Processing one note at a time, giving an explicit completeness count and raising a range flag are structural guards, built into how Anthropic's clinical-note-extract skill works instead of applied as a post-hoc check. The skill takes this approach because some extraction failures leave nothing in the output to show that they happened. Its `failure-modes.md` identifies those silent failures as numbers 1, 6 and 7: batched-document recall collapse, silent output truncation, and unit/value confusion on numerics.